**Q: Our situation is the reverse of most plants: the ERP is connected but we have no export files at all. What does data-consolidate produce?**

With no files, the data-consolidate skill in Claude for Manufacturing runs on the live connectors alone and treats that as a complete outcome. Claude asks for the date window, or takes it from the plant context, then pulls the ERP and any live CMMS (maintenance system) connector scoped to that window.

It emits the workbook tabs those connectors can fill: parts, production work orders, sales orders, inventory, assets, purchase orders and maintenance work orders. The skill also tells Claude to state that every source in the run was connector-sourced, which means the freshness banner shows connector timestamps and not an export cadence.